**`session` and `store` in the Claude apps gateway**

`session` and `store` are two of the five required sections of the Claude apps gateway's configuration file, `gateway.yaml`. The `session` block configures the bearer tokens that the gateway itself mints, namely their secret and their lifetime. The `store` block configures PostgreSQL, the database in which the gateway holds device grants and rate-limit counters. Neither block may be left out of the file.